**Checking and changing the plugins of a Claude Tag bundle**

A Claude Tag bundle's plugins are addressed by the bundle's ID, at /v1/organizations/claude_tag/bundles/{bundle_id}/plugins. GET reads them, POST changes them, and each response is a `BetaClaudeTagBundlePlugins` object. No `create`, `list` or `delete` method exists for them in the Anthropic TypeScript SDK, which offers only the beta methods `retrieve` and `update` on `client.beta.organization.claudeTag.bundles.plugins`.

```typescript
const { plugins } = client.beta.organization.claudeTag.bundles;

await plugins.retrieve(bundleID, { ...params }); // GET
await plugins.update(bundleID, { ...params });   // POST
```